**If I skip `name` and `description` when creating an organization webhook endpoint, do they come back as null?**

They come back as empty strings. In the Claude API, both are optional in the body of `POST /v1/organizations/webhooks`, and the returned `BetaNewOrganizationWebhookEndpoint` object still contains both as string fields. `name`, the short label, is `""` when you gave none, and `description`, the notes about the endpoint, is `""` when you gave none.

Code that checks for an unlabeled endpoint should compare against the empty string. The operation is in beta and requires `anthropic-beta: webhooks-2026-10-07`. It returns `404` until Anthropic turns the feature on for your organization, and it's unavailable to organizations with HIPAA readiness enabled.